The Zendesk MCP Bridge plugin for Claude lists three ticket tools, all prefixed `C_tickets_`, whose names refer to creating a ticket, getting one by ID and updating one. Its tool list also has one tool for users and one for incidents, named for getting a user by ID and listing active incidents.

```
C_tickets_createTicket
C_tickets_getTicketById
C_tickets_updateTicket
C_users_getUserById
C_incidents_list_active_incidents
```